**Questions about turning off the Artifact tool in Claude Code**

*What does the tool do, and which setting controls it?*
The Artifact tool publishes session output as a private web page on claude.ai. The Boolean setting `enableArtifact` turns it off. By default the key is unset, and the tool follows your account's availability.

*Do I need to edit JSON to disable it for myself?*
Usually not. Run `/config` and turn the **Artifacts** row off. Claude Code then writes `enableArtifact` to your user settings, `~/.claude/settings.json`.

*How does a team disable it for a repository?*
The key is valid in any settings file, including the project file `.claude/settings.json`. A value of `false` turns the tool off for every session that file applies to:

```json
{
  "enableArtifact": false
}
```

*A project file disabled it. Can I set `true` in my own settings?*
You can write it, but it changes nothing. `"enableArtifact": true` is equivalent to leaving the key unset. It never overrides a `false` from another file, and it also cannot override the `CLAUDE_CODE_DISABLE_ARTIFACT` environment variable or your organization's admin setting. Each file has the power to turn the tool off, and no file has the power to turn it on again.

*Why has the **Artifacts** row disappeared from `/config`?*
Something other than your own user settings is keeping the tool off. Claude Code hides the row in that situation because switching it on there would have no effect. The places to inspect are the other settings files that apply to the session, the `CLAUDE_CODE_DISABLE_ARTIFACT` variable, and the organization's admin setting.